Customize, in the Claude sidebar, is where a Claude Cowork user adds more connectors, which link Cowork to services it can read from. The guided `/setup-claude` flow connects the tools used by the plugin it installs, and Customize extends that set afterward. Users can also browse all plugins in Cowork, each of which packages the skills, connectors, and slash commands for a role.